# Practice set: predict the caching outcome in Claude API tool requests

The prompt cache has three levels (`tools`, `system`, `messages`), and `cache_control` markers set its breakpoints.

**1. A Go service changes `ToolChoice` on turn six, using a model with preserved thinking. What breaks?**
The messages cache is invalidated, but the thinking blocks stay valid. `ToolChoice` is the Go and C# name for `tool_choice`; Java and PHP use `toolChoice`. A change of effort level likewise leaves thinking blocks valid. Because this service varies the setting mid-conversation, it should consider putting breakpoints before the variation point.

**2. A text-only conversation receives its first image.**
Going from no images to images present invalidates the messages cache. Changing `disable_parallel_tool_use` has the same effect.

**3. An application adjusts its thinking parameters between turns. Are the tool and system caches safe?**
That depends on the model. The messages cache is lost in every case. Models that render the thinking configuration ahead of the tools and system prompt lose those two caches too.

**4. A computer use agent marks four member `tool_result` blocks in one batch action.**
The markers are accepted, but each takes effect at the end of the batch, so together they form one breakpoint. They still use up the request's limit of four. The rule covers member `tool_use` blocks and the browser use toolset as well: at most one marker per turn.

**5. All markers in a request use a 1-hour TTL and code execution runs. Why does `usage` show tokens under `cache_creation.ephemeral_5m_input_tokens`?**
In requests that have a `cache_control` marker, the API adds its own breakpoint on server tool results. That breakpoint always has the default 5-minute TTL, regardless of the TTL on the developer's markers.